**Q: Quick one: our app authenticates to other Azure services with `DefaultAzureCredential`. Can it feed Claude API federation as well, and with what scope?**

Yes, and it is the better choice when the Azure Identity client library is already in your workload. Request the Microsoft Entra token with the scope `api://<APP_ID>/.default`, where `<APP_ID>` is the client ID of the app registration representing the Claude API audience. You then skip direct calls to the Azure Instance Metadata Service (IMDS) or `IDENTITY_ENDPOINT`.

Supply that token through the Anthropic SDK's identity token option, such as `identity_token_provider` in Python or `IdentityTokenProvider` in C#. The library selects the correct endpoint on every Azure platform, including Azure Kubernetes Service (AKS) with Entra Workload Identity.